Loomi Connect, a plugin in the Claude marketplace, gives Claude read access to two groups of Bloomreach data. The first group is Marketing and analytics objects: projects, customers and events, segmentations, campaigns, scenarios, reports, catalogs, and related configuration. The second group belongs to Bloomreach Search and consists of merchandising, catalogs, categories, and performance data. Reading stays within what the signed-in user's permissions already allow.